Marcus leads a platform team whose developers use Claude Code with several MCP servers and a handful of hooks. He wants one wall around all of it: the file tools, the servers, the hooks, and the shell commands. So far the team has only enabled the sandboxed Bash tool.

That tool alone won't give him a single wall, because it restricts shell commands while MCP servers and command hooks keep running unconstrained on the host. The fix is to isolate the entire Claude Code process. Three options place built-in tools, MCP servers, and hooks behind one OS boundary:

- the sandbox runtime (`@anthropic-ai/sandbox-runtime`, a beta research preview), which needs no Docker
- the dev container, which requires Docker
- a custom container, which also requires Docker

If Marcus's team has no Docker available, the sandbox runtime is the place to begin.